**Q: We have `autoModeEnabled` set to `false`, so the provider never reviews anything Claude runs in Claude Desktop on 3P. Correct?**

Not on Claude Desktop 19.39161.1 or later. In those versions, a session in the Claude tab in **Manual** mode asks your inference provider to review Claude's shell commands and the sub-agents that Claude starts, even where `autoModeEnabled` is `false`. This covers the runs of a scheduled task and any chat with advanced file analysis on.

There is no Claude Desktop setting that switches this review off. Each request of such a session describes the session to the provider, with details such as folder paths and a user name.